Changing a Zoom app's scopes should be followed by a fresh authorization. Two related questions belong to the same check: whether every required scope has been added to the app, and whether the app's type supports what it is being asked to do. The partner-built Zoom plugin for Claude groups these under step 4, "Confirm Scope and App Type Alignment", of its OAuth 5-Minute Preflight Runbook.